**The `aws_role` execution identity**

`aws_role` is a `type` for the `execution_identity` parameter of Create Agent (`POST /v1/agents`), the beta Claude API endpoint for Claude Managed Agents. It makes an AWS IAM role the execution principal for the agent's runs. The object has a second field, `role_arn`, which holds the role's ARN and allows at most 2048 characters.

```json
{
  "execution_identity": {
    "type": "aws_role",
    "role_arn": "arn:aws:iam::123456789012:role/my-agent-runner"
  }
}
```